**Q: Half my team works in Claude Code and half uses a different agent tool. Is the `claude-api` skill locked to Claude Code?**

No. Claude Code comes with the `claude-api` skill bundled, so those teammates already have it. The skill is also an open-source Agent Skill, published in the Anthropic skills repository at https://github.com/anthropics/skills. The rest of the team can install it from there, provided their environment supports Agent Skills:

```bash
npx skills add https://github.com/anthropics/skills --skill claude-api
```

Either route gives Claude reference material for the Messages API and Claude Managed Agents (beta). A few subcommands are tied to Claude Code, though: `/claude-api managed-agents-secure` belongs to the bundled skill, and `/claude-api user-profiles` belongs to the skill bundled with the latest Claude Code version.